For months Hannah has kept an automatic after-edit check in her own Claude Code `settings.json`, and she pastes it into chat whenever a teammate asks for it. She now has a team plugin and wonders how much rewriting the move will take.

It takes no rewriting of the format. Her check is a hook, an action Claude Code runs automatically at a lifecycle point. A plugin keeps its hooks in `hooks/hooks.json` at the plugin root, under a top-level `"hooks"` key, in the same shape as the `hooks` object in `settings.json`. An existing settings hook can be copied in unchanged:

```json
{
  "hooks": {
    "PostToolUse": [
      {
        "matcher": "Write|Edit",
        "hooks": [
          {
            "type": "command",
            "command": "\"${CLAUDE_PLUGIN_ROOT}/scripts/format.sh\""
          }
        ]
      }
    ]
  }
}
```

The plugin manifest, `.claude-plugin/plugin.json`, also has a `hooks` key. It doesn't replace the file: hooks from `hooks/hooks.json` and from the manifest key both load.